A team that wants Claude Code cloud sessions to run on its own machines needs two things before it starts any process. First, it needs a Team or Enterprise plan, since those are the plans on which this public beta is available. Second, an Owner has to enable the feature by opening the **Cloud environments** admin page (claude.ai/admin-settings/cloud-environments) and turning on the option there. The feature is called self-hosted environments, and the option's label is **Allow self-hosted environments**.